Every use of `web_fetch`, the tool that reads web pages, adds one model request on a self-hosted Claude Managed Agents server. The inference provider charges you for that added request. An agent that fetches three pages during a session, for example, produces three additional model requests, and each of them is billed by the provider.